An engineer at a landscaping company, Luis, queries the National Weather Service with a latitude and longitude and is puzzled that the reply contains no day-by-day forecast for Claude to use.

The C# weather server from the MCP (Model Context Protocol) tutorial solves this with two requests inside its `GetForecast` tool. The first goes to `/points/{latitude},{longitude}` (stored in `pointUrl`), and the tool reads a forecast URL from `properties.forecast`, throwing an exception if none is provided. The second request fetches that URL and reads `properties.periods`:

```csharp
using var jsonDocument = await client.ReadJsonDocumentAsync(pointUrl);
var forecastUrl = jsonDocument.RootElement.GetProperty("properties").GetProperty("forecast").GetString()
    ?? throw new Exception($"No forecast URL provided by {client.BaseAddress}points/{latitude},{longitude}");

using var forecastDocument = await client.ReadJsonDocumentAsync(forecastUrl);
var periods = forecastDocument.RootElement.GetProperty("properties").GetProperty("periods").EnumerateArray();
```

`ReadJsonDocumentAsync` is the server's own `HttpClient` extension that performs a GET and parses the JSON. Luis had stopped after the first call.